**Briefing: the Tray iPaaS plugin**

Tray iPaaS is a plugin listed in the Claude marketplace at claude.com/marketplace/plugins/tray-ipaas. It is meant for working with Tray workflows in natural language, which means that the user describes the work in ordinary words. The listing limits its scope by region: the plugin is "For Tray workspaces in the US region."

The listing describes the plugin's abilities in two groups of three. The first group covers the workflows themselves. With Tray iPaaS, a user can build a Tray workflow, run it, and validate it, and natural language is the means for all three actions.

The second group covers connectors, authentication and integrations. According to the listing, users can research connectors, configure authentication, and test integrations. These three tasks are done without leaving the user's AI IDE, where IDE stands for integrated development environment.

Taken together, the marketplace description names six activities:

1. Building Tray workflows
2. Running Tray workflows
3. Validating Tray workflows
4. Researching connectors
5. Configuring authentication
6. Testing integrations

The US-region condition is stated for the plugin as a whole, so it covers every item on this list.